In a Zoom CoBrowse SDK integration the order runs from customer to agent: the customer starts sharing, that action produces the shareable context (a PIN and session), and the agent uses this information to join. Developers who instead build an endpoint where the agent creates the session tend to be confused when the customer side seems to generate the PIN. The cobrowse-sdk troubleshooting guide in the Zoom plugin for Claude describes this mix-up and gives the customer-first ordering as its fix.